**Our routing prompt lives in the repo, so every wording tweak means a PR, a CI run and a deploy. Would moving to Claude Managed Agents just move that pain somewhere else?**

It removes most of it. Claude Managed Agents stores an agent's system prompt on the server rather than in your application code. You change it with `client.beta.agents.update` in the Python SDK, and each session chooses which version of the agent to use. Neither changing nor reverting a prompt requires a pull request on application code, a CI run, a rebuild or a deployment of your running service. Review does not vanish, but you have to arrange it: `agents.update` has no built-in approval step, so production callers should pin a version number held in config, and that number is what gets reviewed.